**Briefing for estimators: reading ranges and flags on the internal sheet**

Quotes prepared with the quote-build skill, part of the Claude for Manufacturing plugin, come with an internal cost sheet. Hour ranges appear there and nowhere on the customer's quote. For each operation you will find a low, an expected and a high value for setup, and the same three for run, with the origin of each bound written beside it.

When the basis is a routing (rung 1), the expected figure is the routing standard. Its low and high are drawn from recorded actuals for that operation if they exist. If you see "no spread available", there were none, and the range is one point. When the basis is closed-job actuals (rung 2), the expected figure is the median of the recorded work orders, bracketed by the lowest and highest of them.

If an operation has two or more rungs, the skill calculates (other − basis) ÷ basis in code, separately for setup and for run, and lists the results in the figures block. As an illustration with made-up numbers, a basis of 10 min/pc and a cross-check of 12 min/pc give +20%. That would be flagged under the fallback of 15%, which is labelled "default threshold, not plant-set" and applies only when the Plant context has no `Variance flag threshold`.

A flag always arrives with its drivers, the specific differences between the two figures. Expect entries such as a tool-change allowance, a feed calculated at nominal diameter, a finish pass that one source includes and the other lacks, a revision change, or a backflushed standard.